**Q: I've been burned by scaffolders that install outdated packages. How does `/new-sdk-app` decide which Claude Agent SDK version to install?**

It is written to use the newest one. The `/new-sdk-app` command, from the Agent SDK Development Plugin (`agent-sdk-dev`) in `anthropics/claude-plugins-official`, states the rule as "ALWAYS USE LATEST VERSIONS". Before installing any packages, Claude is to check the latest versions with the WebSearch tool or directly on npm or PyPI. After installation, it must verify the installed version and tell you what it is, for example with:

```bash
npm list @anthropic-ai/claude-agent-sdk
pip show claude-agent-sdk
```

The first command applies to TypeScript and the second to Python. Claude is also told to check the official documentation for version-specific requirements, such as the Node.js version or Python version.